# How to trace an External Storage bucket through the Compliance API feed

External Storage is a storage bucket that an organization owns and registers. These steps use the Compliance API activity feed on Claude Platform to find which bucket was registered and whether it was activated.

**1. Request the External Storage activity types.** There are five, and the `activity_types[]` query parameter selects them:

```http
GET /v1/compliance/activities?activity_types[]=org_external_storage_created&activity_types[]=org_external_storage_activated&activity_types[]=org_external_storage_updated&activity_types[]=org_external_storage_draining&activity_types[]=org_external_storage_deleted
```

This filter cannot be combined with `exclude_activity_types[]`. Continue paging until `has_more` is `false`, because a page can hold fewer than `limit` activities while more remain.

**2. Group by ID.** Every one of the five types has an `external_storage_id` string, the tagged ID of the External Storage.

**3. Read the registration.** The `org_external_storage_created` activity marks the organization registering its bucket. Its `provider_config` describes the cloud provider and the settings there, in one of two shapes:

| Shape | Bucket | `type` | Fields |
|---|---|---|---|
| `Aws` | Amazon S3 | `"aws"` | `account_id`, `bucket_name`, `region` |
| `Gcp` | Google Cloud Storage | `"gcp"` | `bucket_name`, `project_number`, `region` |

For AWS, `account_id` is the account that owns the bucket. For Google Cloud, `project_number` is the number of the project that holds it.

**4. Look for activation.** Registration and activation are separate activities. An `org_external_storage_activated` activity with the same `external_storage_id` shows that the storage passed verification and the organization then activated it. That activity does not repeat `provider_config`, so take the bucket name from step 3.